**`CLAUDE_CODE_SKIP_FOUNDRY_AUTH`**

`CLAUDE_CODE_SKIP_FOUNDRY_AUTH=1` is for Claude Code setups that reach Microsoft Foundry through an LLM gateway (an organization's proxy to the model provider) that injects its own `Authorization` header. Leave both credential variables, `ANTHROPIC_FOUNDRY_API_KEY` and `ANTHROPIC_FOUNDRY_AUTH_TOKEN`, unset. Claude Code then sends requests without an Azure credential and preserves the `Authorization` header you supply, for example through `ANTHROPIC_CUSTOM_HEADERS`.

```bash
export ANTHROPIC_FOUNDRY_BASE_URL=https://llm-gateway.example.com/foundry
export CLAUDE_CODE_SKIP_FOUNDRY_AUTH=1
export CLAUDE_CODE_USE_FOUNDRY=1
```